**When npm 12 skips Claude Code's install script**

An install of Claude Code through npm 12 can end up with the install script skipped by npm. Version 2.1.346 (December 11, 2026) made that situation easier to resolve and to detect. The fix is spelled out in the error message as a command to run, and a script can recognize the condition by the exit code, because `claude` returns status 126.